**Q: Acme has three accounts with us but one Anthropic organization. How does a Managed Agents grant say which account the token is for?**

Through `aud_tenant`. When customers can hold several accounts, give each account an identifier, such as `acme-prod`, for the customer to set as `aud_tenant`. This applies to workload authorization grants in Claude Managed Agents (beta, by request), the signed JWTs that your authorization server exchanges for access tokens.

Once you use `aud_tenant`, three rules follow. Reject any grant that doesn't include it. Check that the account it names belongs to the customer identified by `iss`, the customer's Anthropic issuer URL. Then issue the access token for that account.